Shift supervisors at a logistics firm drop into a running video briefing whenever they are free. The internal tools developer needs code that shows a latecomer everyone who is already on camera.

The Zoom plugin in Anthropic's `knowledge-work-plugins` repository offers a pattern for the Zoom Video SDK for Web. It is needed because `peer-video-state-change` events do not arrive for participants whose video was on before the join.

```javascript
async function renderExistingParticipants() {
  await new Promise(resolve => setTimeout(resolve, 500));

  const participants = client.getAllUser();
  const currentUserId = client.getCurrentUserInfo().userId;

  for (const participant of participants) {
    if (participant.userId === currentUserId) continue;

    if (participant.bVideoOn) {
      const element = await stream.attachVideo(
        participant.userId,
        VideoQuality.Video_360P
      );
      const container = document.getElementById(`video-${participant.userId}`);
      if (container) {
        container.appendChild(element);
      }
    }
  }
}
```

The 500 ms wait lets the participant list populate. The loop skips the supervisor's own `userId` and attaches only those with `bVideoOn` true. The function is called after joining and starting one's own video.